For someone without an engineering background, faster AI code writing did not close the distance between "I have an idea" and "I have a working application." Environment setup, deployment configuration, cross-file debugging and infrastructure management still stood in the way. Anthropic's case study presents this gap as the challenge Replit took on. Closing it meant an agent that designs schemas, writes frontend and backend code, tests the result and fixes its own bugs, running on a model whose reasoning can keep a complex project in working memory for hours.